Three `input_required` results of four requests each respect Claude's chat limit of four per result, yet they add up to 12, and the person may never see the last two. Claude can cancel anything past the tenth request in a tool call without displaying it. A remote MCP server on specification 2026-07-28 therefore needs a running count across rounds. The ceiling of 10 is the requests-per-tool-call limit for MCP elicitation, the feature for asking the person for input, in a Claude chat conversation.